"Who decides what runs next, and do I have to wire the chat session to the GPU somehow?" A structural biologist used to chaining design programs by hand puts this to a colleague before trying an assisted run on one machine.

In Route A of Binder Gauntlet, the single-machine setup for the skill in Anthropic's `anthropics/life-sciences` repository, Claude Code manages the loop. It chooses the site, runs the tools, reads the results, applies the checks and writes the report. There is nothing to set up between the session and the GPU, because the design and prediction tools run on the same machine as Claude Code. Only Claude Code and the open-source tools are needed. The guide also says that the user's compute, files and designs stay inside the user's own infrastructure.